Viktor, an Owner at a software company, wants Claude silent across Slack while staff finish training. Visiting dozens of channels one by one seems the only way.

Claude Tag, the Claude app in Slack, has an organization-wide switch. Viktor goes to **Claude's access > Channels**, opens the **Slack** page, and looks at the top of the **General** tab. What happens depends on the label he sees.

If it reads **Respond in all channels**, turning it off stops Claude in every channel except in workspaces and channels whose own switch is on. A support channel with **Enable Claude Tag in this channel** turned on would keep getting answers, so he has to turn those switches off too for full silence.

If it reads **Respond in channels**, turning it off stops Claude in every channel of every connected workspace.